**What keeps the tool loop in the Rust MCP client from running forever if Claude keeps asking for more tools?**

A cap on rounds. The loop in `process_query`, in the Rust client from the Model Context Protocol (MCP) "Build an MCP client" tutorial (docs version 2026-07-28), is written as `for _ in 0..MAX_TOOL_TURNS`, where `MAX_TOOL_TURNS` is the constant that limits tool-use rounds. Once the rounds are used up, the client keeps the text of the last reply. If that reply also contains `tool_use` blocks, meaning requests for more tools, those tools are not run, and a note is added to the output:

```rust
if wants_tools {
    final_text.push(format!("[Stopped after {MAX_TOOL_TURNS} tool-use turns]"));
}
```

The query then returns the collected text normally, without an error.